**Using `thinking-binding-controls-2026-08-01` only to observe**

Sent with `prefix_mismatch_behavior` unset, the beta header `thinking-binding-controls-2026-08-01` adds the `input_transformations` array to Claude API responses and leaves the model's input untouched. Claude Fable 5.1, Claude Opus 5.5, Claude Sonnet 5.5, and Claude Haiku 5.5 might return no error when thinking blocks fail the prefix check on `system`, `tools`, and earlier messages. Those blocks then reach the model. Logging the array finds them in production. In this Python function, `client` is an `anthropic.Anthropic()` instance:

```python
def send(client, model, messages):
    response = client.beta.messages.create(
        model=model,
        max_tokens=16000,
        thinking={"type": "adaptive"},
        messages=messages,
        betas=["thinking-binding-controls-2026-08-01"],
    )
    print(response.input_transformations)
    return response
```